**How shard 1's output disappears from the conversation**

An application reported "Shard 1 copied" for a running copy job, discarded Claude's empty reply, and then overwrote that block with "Shard 2 copied". The first line is now gone from `messages`. A message on the Claude Messages API holds one result per call, so the fix is a single replacement block that contains the earlier output and the newer output. Its `status` comes from the newer result, whether that result is running or final. Async tools require this merge when the trailing `user` message holds a progress update for the call.